Step one of a museum network's staff-directory importer succeeds: it fetches the list of Claude Enterprise organizations. Step two asks for the people in the first organization and fails with 403 Forbidden, although both steps send the same key.

The cause is the key's scopes, the permissions chosen for a Compliance Access Key (`sk-ant-api01-...`). The Compliance API splits its directory across two of them:

- `read:compliance_org_data` covers the organization directory and settings endpoints.
- `read:compliance_user_data` covers the user, user-preference, and group-member endpoints.

The importer's key holds only the first scope. List organizations therefore works, while List organization users returns 403 Forbidden. For full directory enumeration, create the Compliance Access Key with both scopes. That key can then list the organizations and go on to list the users in each one.